**Q: What does the sample Acme Insurance manual in claude-cookbooks say about working out how much a claim pays?**

Section 3, "Payout Calculation Rules", of `cost_optimization/assets/policy_manual.md` in anthropics/claude-cookbooks sets out invented rules for this. The deductible is subtracted from the gross covered loss before payment and is waived in three listed cases, one being a glass-only loss under the Full Glass endorsement. Actual Cash Value (ACV) is defined as replacement cost minus depreciation. A depreciation table covers wear parts such as tires, batteries and exhaust systems, with a method and a maximum for each; batteries lose 20% per year of age, up to 80%. A second table caps hourly body, refinish, mechanical and frame labor rates across three regions. Every figure is illustrative sample data.